Two departments at Amara's company use separate Asana accounts. Claude already works with the first from Slack, and she wants it to hold a key for the second as well without disturbing the existing setup.

A Claude Tag connector can hold more than one credential for the same service. With the **Owner** role or the **Claude Tag Admin** permission, Amara goes to **Organization settings > Claude Tag**, opens the **Claude's connectors** tab under **Claude's access**, and selects Asana. She opens the **⋮** menu at the top of the connector's page and selects **Add credential**.

A first credential added from that tab is on in all of Slack, but a second one is off everywhere at the start. Claude can't use the new key until Amara chooses its workspaces or channels under **Assign access** on the same page.